**New to the Python SDK. How do I pull a week of token usage, per day and per model, laid out like the legacy daily report?**

Call the beta Usage and Cost Analytics API with daily buckets:

```python
import anthropic

client = anthropic.Anthropic()

rows = client.beta.organization.analytics.usage.list(
    starting_at="2026-09-01T00:00:00Z",
    ending_at="2026-09-08T00:00:00Z",
    time_bucket_width="1d",
    group_by=["model"],
    limit=1000,
)

for row in rows:
    print(f"{row.starting_at} {row.group.model}: {row.usage.total_tokens}")
```

Three steps turn this into the legacy Usage and Cost API's daily shape. Add `order_by=time&order=asc` to the request for chronological days, since this sample otherwise ranks by `total_tokens`. Group the rows by `starting_at`. Then fill in zeros for days with no rows, but skip recent days: their data might not have arrived yet, so a zero there could be wrong.